**So I'm guessing Carvana dropped its own Slack bots because they just didn't work?**

They did work. The trouble was upkeep and access control. In Anthropic's case study on Carvana's move to Claude Tag, Alex Devkar, Carvana's SVP of Engineering and Analytics, said: "Our internal tools demonstrated what was possible, but maintaining them required time and resources that could be better spent running the business." A small team had to babysit the two homegrown bots on top of its real work. Access controls were the bigger challenge. The bots stayed limited largely because connecting them to additional services while preserving team-specific permissions would have required significant additional work.